**My shell always exports `ANTHROPIC_AUTH_TOKEN`. Which credential wins when I read a flagged message: that one or my sign-in?**

The environment variable wins. On Claude Platform, reading a Safety Case's flagged messages through the Safety Cases API (beta) uses an access token with the `flagged_messages:read` scope. The CLI and the SDK pick that token up from your CLI sign-in or your Workload Identity Federation settings, but variables such as `ANTHROPIC_AUTH_TOKEN` and `ANTHROPIC_API_KEY` override it.

Clear both before the read:

```bash
unset ANTHROPIC_API_KEY ANTHROPIC_AUTH_TOKEN
```

Those two aren't the only candidates, so also unset any other variable that overrides the token. The same check applies to a federated workload's environment.